`gateway.replicaCount` takes the value `1` on a second Helm install placed beside one default install of a Claude Enterprise MCP tunnel during a certificate option change. The default install has two tunnel clients (pods and hosts count as clients), and the tunnel's total must stay at three or fewer. Where three clients are already running, reduce the count on one existing install and apply that change before the second install is added.